A travel-planning site in Java needs current information about festivals and closures. Its developer has been scraping pages and pasting them into Claude prompts, and he runs one deployment on Vertex alongside the main one.

Web search on the Claude API lets Claude look things up. In the Java SDK it is non-beta, and the class to choose depends on the model and the platform. `WebSearchTool20260318`, from `com.anthropic.models.messages`, is the variant with dynamic filtering, for Claude 4.6 and later models, Fable and Mythos included. `WebSearchTool20250305` is the one for older models, for Vertex, and for Foundry deployments hosted on Azure.

So the main deployment, which calls the Claude API on a Claude 4.6 model through `client.messages()`, uses `WebSearchTool20260318`. The Vertex deployment uses `WebSearchTool20250305`.